**How `anthropic.Anthropic()` finds credentials**

`anthropic.Anthropic()` is the client of the Anthropic Python SDK, and it locates Claude API credentials on its own. It accepts either of two sources: the `ANTHROPIC_API_KEY` environment variable, or a profile created by running `ant auth login`. With one of them in place, the constructor can be called with no credential argument.

```python
import anthropic

client = anthropic.Anthropic()
```